# Postmortem: The Report Collector That Saved Nothing

**System.** A Python service ran Claude Managed Agents sessions (beta) whose agent wrote a report into `/mnt/session/outputs/`, the directory from which an agent's files can afterwards be listed and downloaded. A collector fetched them when the session went idle.

**Symptom.** Some runs left an empty local folder.

**Investigation.** The engineer fetched an affected session with `client.beta.sessions.retrieve(session_id=...)` and printed `session.status` and `session.usage` to see its state and what it had consumed. Listing the files by hand a minute later showed the report.

**Cause.** The collector called `files.list` the instant `session.status_idle` arrived. Output files show up after a short indexing delay, roughly 1 to 3 seconds, and the collector never asked again.

**Second defect.** The collector also tried to download every listed entry. A list scoped to a session includes the input files mounted into it, so entries whose `downloadable` field is false must be skipped.

**Fix.** Retry once or twice on an empty list, filter on `downloadable`, and build the path from `f.id`, since `f.filename` cannot be trusted as a path.

```python
import os
import time

for attempt in range(3):  # first call plus two retries
    files = client.beta.files.list(
        scope_id=session.id,
        betas=["managed-agents-2026-04-01"],
    )
    if files.data:
        break
    time.sleep(2)

out_dir = os.path.join("session_files", session.id)
os.makedirs(out_dir, exist_ok=True)
for f in files.data:
    if not f.downloadable:
        continue
    file_content = client.beta.files.download(f.id)
    file_content.write_to_file(os.path.join(out_dir, f.id))
```